A continuous improvement lead is mapping which parts of the Claude for Manufacturing plugin feed into which, and what number should judge each one. She can't find where the setup interview fits, or which plant figure it is meant to move.

The `onboarding` skill is not part of any skill chain. It describes itself as the utility every chain depends on. The configuration it captures keeps the other skills from hard-coding assumptions or re-asking the same questions every run, and nine other skills read what it produces.

Its metric is adoption and setup quality, and it has no plant metric. On her map, `onboarding` sits beneath all the chains as a shared dependency, with no plant figure assigned to it.